# Worked example: four tickets after a Claude Desktop update

A support engineer looks after a third-party (3P) deployment of Claude Desktop, which uses the company's own model provider. Devices moved to v5.11492.0, released on 2026-11-12, and four tickets followed.

**A scheduled run skipped a connector tool.** The tool was set to `ask`, and the policy named its connector by URL. This release made such tools show the approval prompt in Auto and bypass modes whether the connector is named by name or by URL, for connectors that the app itself connects to. In an unattended scheduled run, the tool does not run without a person's approval. While checking policy, the engineer also compared names with the updated help for `orgPluginSettings` and `managedMcpServers`, which says to copy a plugin server's name exactly as declared, including capitals.

**A developer's Auto mode setting was ignored in Code.** The developer had set `CLAUDE_CODE_AUTO_MODE_MODEL` on the device, and that variable no longer counted in Code. The engineer set `autoModeClassifierModel`, which selects the model behind Auto mode's built-in safety check in Code and Cowork. Without it, Claude Code makes the choice, and actions reviewed by the provider itself don't use it.

**Claude's file tools refused a folder on a Windows SSH host.** The path was a junction inside an allowed folder, and it pointed outside `allowedWorkspaceFolders`. Sessions and file tools began refusing such junctions and folder links in this version. Adding the target folder to the list restored access.

**An internal site stopped loading in a preview pane.** The site required a client certificate and `builtinBrowserEnabled` was on. After this breaking change, the built-in browser and preview panes sent certificates only to sites in `builtinBrowserClientCertificateHosts`, so the engineer listed the site. Gateway and connector connections were unaffected.